**Q: I found two date-stamped strings in our codebase, `fine-grained-tool-streaming-2025-05-14` and `context-1m-2025-08-07`. When did the Anthropic TypeScript SDK start supporting them?**

Support for `fine-grained-tool-streaming-2025-05-14` was added to the client in version 0.54.0, released on 2025-06-11. The `context-1m-2025-08-07` beta was added in version 0.60.0, released on 2025-08-13.

In both cases the Anthropic TypeScript SDK release came after the date embedded in the name: four weeks later for fine-grained tool streaming and six days later for `context-1m-2025-08-07`. Note that `context-1m-2025-08-07` was added as a beta. Version 0.60.0 was the first release in which the SDK had support for both of them.